Priya builds a recipe planner that runs inside Claude as an MCP App, an interactive interface supplied by a connector. She added a "View full recipe" button, and testers report that a dialog interrupts them every time, showing the recipe's web address and asking whether to continue. She assumes something is broken.

Nothing is. When an MCP App sends a `ui/open-link` request for a web URL, Claude's default is to show an **Open external link** confirmation modal before navigating, with the destination URL displayed in it. The modal exists to protect users: without it, an embedded app could silently redirect them somewhere they never chose to go. Priya's testers are seeing the standard behavior. Only a connector published in the Connectors Directory can declare trusted destinations that skip it.